A plumbing contractor has connected his accounting software and expects the month-end close to run entirely from it. He wonders whether he still has to download anything from his bank.

If his books are in MYOB, he does. In the month-end-prep skill of Anthropic's small-business plugin, MYOB supplies the profit and loss statement (P&L) and the AR/AP balances, which are the amounts customers owe the business and the amounts the business owes suppliers. It supplies no bank balances. For that reason the bank side of the close has to come from a bank statement, and the contractor should have the statement for the target month ready. The MYOB mapping is in the skill's `reference/v2_sources.md` file. If MYOB is not connected at all, the skill also asks for the P&L and the transaction detail as two exports.